An operations lead at a startup is tired of hiring recommendations that end in a vague "it depends." He wants his own template to state when to proceed, when to wait and when to stop.

The sample report `hiring_decision.md`, from the chief of staff agent example for the Claude Agent SDK in the anthropics/claude-cookbooks repository, shows one such structure. Its decision framework has three tiers, headed "GO if", "PAUSE if" and "ABORT if". For the made-up company TechStart Inc, GO requires July/August revenue growth above 12% month over month, an Engineering Manager hired, Series B fundraising conversations started, key engineer retention secured and cash above $9M. PAUSE covers growth under 10% for 2 consecutive months, cash runway below 15 months, or customer churn above 5% in a single month. ABORT follows negative growth, runway below 12 months or a critical engineer's resignation. These thresholds are sample data.